Keeping a long Messages request non-streaming in Go is possible, with caveats. The Anthropic Go SDK otherwise refuses it with `streaming is required for operations that may take longer than 10 minutes`, and a deadline on the context doesn't lift that refusal. What lifts it is a non-zero `option.WithRequestTimeout()` on the client or the request, sized to cover the full response. Idle connections can drop even then. For response headers that take more than 10 minutes, add a client of your own with `option.WithHTTPClient()`.

```go
message, err := client.Messages.New(context.TODO(), params,
	option.WithRequestTimeout(15*time.Minute),
	option.WithHTTPClient(&http.Client{}),
)
```

Here `params` is an `anthropic.MessageNewParams` value.